**Values and characters that need care in an MCP skill's header**

Text like yes, 12:30, or 0755 can be given a different type by YAML, so a skill author writes `"yes"`, `"12:30"`, and `"0755"` with quotation marks. An ampersand is fine within a word, as in `R&D`, but anywhere else a space has to follow it. Two things are excluded altogether: YAML anchors, and the sequence `---` within a value. These rules apply to the `SKILL.md` frontmatter of any skill that an MCP server gives Claude through the Skills extension.